**Our MCP server is moving to a new address. I assume I can just edit the URL in my `anthropic_beta_vault_credential` static bearer config and Terraform will patch the existing credential?**

No, that edit will not be applied in place. In the Anthropic Terraform provider's `anthropic_beta_vault_credential` resource, `auth.static_bearer.mcp_server_url` cannot be updated on an existing credential. When you change it, Terraform replaces the resource, which means it destroys the current credential and creates a new one. The argument is an optional String marked sensitive, and it holds the URL of the MCP server that the credential authenticates against, for example `"https://example-server.modelcontextprotocol.io/sse"`. The token in the same block behaves differently: a new `token_wo` value can be sent to the API in place by changing `token_wo_version`.